A login flow failing with "401 Unauthorized: Token expired" is the bug Anthropic chose to illustrate debugging with Claude. After looking through auth-related files and running the flow, Claude attributes the failure to improper handling of 401 responses, a refresh token absent from the request header, and a refresh mechanism that mishandles expired tokens. The repair touches the refresh logic in `authService.js` and the request interceptor. Testing then shows a successful login, working token refresh and proper redirection on expired tokens. This illustrative demo appears on Anthropic's coding solutions page, claude.com/solutions/coding.